**Anthropic's Qualified Health case study: the heart failure example**

Anthropic's Qualified Health case study uses heart failure to illustrate a care gap. A patient may receive a new diagnosis and start therapy, but the medications and dosages may not align with the latest guidelines. A cardiology team, even at the same hospital, may know those guidelines. It would still not know whether newly diagnosed patients are receiving guideline-directed care, even though that care improves mortality.